The output template of the `/compliance-check` skill, part of Anthropic's Legal Productivity Plugin, begins with a Summary giving a quick verdict: "Proceed", "Proceed with conditions" or "Requires further review". Next come Applicable Regulations and Policies, then Requirements, each marked Met, Not Met or Unknown. Risk Areas follow, rated High, Med or Low with a mitigation for each. The report then lists Recommended Actions in priority order and Approvals Needed, and it ends with Further Review Recommended, naming areas where outside counsel or specialist review is advised.